In a museum's audio-tour admin panel, an "expires" column behaves inconsistently. For permanent exhibit texts, newer PHP code receives an empty value, while an older module gets no expiry field back at all. The difference comes from the beta header. Files API requests that still send `files-api-2025-04-14` get `expiresAt` in the response only when an expiry was set. Through `$client->files` with no beta header, a file without an expiry has `expiresAt` equal to `null`.

The Files API is out of beta, so the older module should move to the header-free call, which needs Anthropic PHP SDK 0.43.0 or later:

```php
use Anthropic\Core\FileParam;

$exhibit = $client->files->upload(
    file: FileParam::fromString($content, 'exhibit.txt', contentType: 'text/plain'),
);
echo $exhibit->expiresAt?->format(DATE_ATOM), "\n";
```

Because no `expiresInSeconds` was passed here, `expiresAt` is `null` and the line prints only a newline.